A cleanup job that tidies up agents in Claude Managed Agents can take a production agent out of service for good. Agents can't be deleted, so their lifecycle ends in a read-only state that blocks new sessions from referencing them. Nothing brings an agent back from there, since unarchiving doesn't exist. The operation with this one-way effect is archive, `POST /v1/agents/{id}/archive`, and production agents should be left out of any routine use of it.